An endless retry loop left a collector at a pet-sitting marketplace hanging all night on a single request, blocking every later scheduled run that should have fetched security sign-offs.

For a scheduled read of Security posture activities from the Compliance API Activity Feed on Claude Platform, failure handling is short. Apply the retries of the Compliance API's error handling, and if the request still fails, end the run. The next run reads its whole look-back window again, so it covers what the failed run left unread, and deduplication on `id` drops the activities that were stored before the failure.

The frequent run's window is 4 hours. If runs fail or stop for longer than that, the next daily re-read, which uses the same loop with a 15-day window, reads the activities they missed.